A developer at a logistics company is building an internal dashboard that shows who signed in, who started chats, and who changed settings in the company's Claude organization. Her first plan was to ask each team to log these actions by hand.

The Activity Feed, part of Anthropic's Compliance API, already holds this record. It captures authentication, chat, file, project, administrative, and platform activity across an organization, so one endpoint covers all six categories:

```text
GET https://api.anthropic.com/v1/compliance/activities
```

Results arrive in reverse chronological order. The first entry in a response is the most recent event, which suits a dashboard that shows the latest actions at the top without re-sorting them.